**No manual header for Claude SDK users**

Setting `anthropic-beta` by hand is unnecessary in code built on a Claude client SDK, because the SDK sends that header itself. The developer only supplies the names of the experimental features and makes the call from the right place. A Java developer adds a name with `.addBeta()` and a Rust developer with `.add_beta()`, both calling through `client.beta()`. In C# and Go the names go in `Betas` under `client.Beta`. PHP calls through `$client->beta`. The default spellings, used in Python, are `betas` for the names and `client.beta` for the namespace.